**Where the Client ID and Secret come from**

When the Express server of the Zoom plugin's Hello World Zoom App exchanges an authorization code for tokens, it builds a Basic authorization header from a Client ID and a Client Secret read from environment variables. The developer supplies both through the project's `.env` file. To find them, the quick start says to open the app at marketplace.zoom.us, the Zoom Marketplace, and copy them from App Credentials.

```javascript
'Authorization': 'Basic ' + Buffer.from(
  `${process.env.ZOOM_APP_CLIENT_ID}:${process.env.ZOOM_APP_CLIENT_SECRET}`
).toString('base64')
```